Priya maintains a release checklist that her team runs in Claude Code. She wrote it as a skill, which is a `SKILL.md` file with instructions and a block of YAML settings at the top called frontmatter. Her frontmatter reads:

```yaml
description: Prepare a release from <branch>
```

When the description is displayed, it says `Prepare a release from &lt;branch&gt;`, and she suspects that her editor corrupted the file.

The file is fine. Claude Code displays the character `<` as `&lt;` and the character `>` as `&gt;` when they appear in a skill's `description` or `when_to_use` field. A placeholder in angle brackets therefore does not display as typed in either field. Priya can fix the display by writing `[branch]` with square brackets, or by moving the placeholder to a separate `argument-hint: <branch>` line.